# Links and Tab stops in Claude Docs: a behavior note

Claude Docs, available on Free, Pro, Max, Ultra, Team, and Enterprise plans, offers two keyboard routes to a link. One starts from the cursor, and the other applies to docs you can only view. The key called Return here is Enter on Windows keyboards.

The cursor route uses Cmd+K (Ctrl+K on Windows). When the cursor is inside an existing link, this shortcut brings up the link's actions, which are open, copy, edit, and remove.

In a view-only doc, the Tab key moves from one item to the next. It stops at:

- links in the text
- mentions of a doc tab (one of a doc's tabs) or of another doc
- any wide table, so that the arrow keys can scroll it
- video play buttons
- buttons beside headings that collapse or expand a section, if the doc has them

The heading buttons appear one at a time, when focus reaches each. Return or Space on one collapses or expands its section.

Opening a website from a view-only doc takes two steps. The first Return on the link doesn't open the site; it displays the address together with buttons for opening or copying it. A second Return, on "Open link," opens the website in a new tab. If focus has landed on "Full URL" rather than "Open link," one press of the Right arrow key moves it to "Open link."